Reviewing the files of a plugin version that members are not receiving because of its content scan is possible in a Claude Enterprise organization, since the scan result never blocks an admin download. The admin needs an Enterprise Admin API key with `read:plugins` and the version's own ID (prefixed `pluginver_`), because the literal `latest` is refused here. The stored zip comes back as `application/zip` from the Plugins API call `GET /v1/organizations/plugins/{plugin_id}/versions/{version}/content`.